**Will the pager survive a newer agent beta?**

A film-archive cataloging tool sends `anthropic-beta: managed-agents-2026-04-01` on its Claude requests and walks its file list with `after_id`. The maintainer plans to adopt a later Managed Agents beta version and asks what might break.

The paging will. Requests carrying `managed-agents-2026-04-01` without `files-api-2025-04-14` get the stable Files API shapes plus one compatibility allowance on `GET /v1/files`. The `before_id` and `after_id` cursors are still accepted, though they can't be combined with `page` or `ids[]`, and the response includes `has_more`, `first_id` and `last_id` alongside `next_page`.

Later Managed Agents beta versions receive the plain shape, `{ data, next_page }`. The maintainer can prepare now, since `next_page` already comes back: replace the `after_id` loop with one that passes `next_page` as the `page` query parameter, and drop `after_id` from those requests.